"I sent the logout, got an error, and now the exported log shows nothing." A developer at a music streaming service hit this while building a chat command that ends a colleague's Claude access on all devices. She wants to know whether anything happened, and how much.

The empty export is expected. In Claude Enterprise, an Admin API request to sign a member out everywhere (in beta) reaches the audit log only if it completes. The second place to look is the Activity Feed, which applies if the organization has the Compliance API. There the sign-out appears as `org_user_trusted_devices_revoked`, with counts of the trusted devices and sessions that the request ended. Trusted devices are the browsers, computers or phones the person registered for sensitive actions.

An interrupted request shows in the Activity Feed with `completed` set to `false`, and nowhere in the audit log.